Claims handlers reviewing eval cases for a Claude-based parcel damage assessor see only case numbers, and keep asking which photo and which request went with each one. The report in the `/claude-api hillclimb` workflow, a loop that scores an app after every change, displays four fields from each `results.jsonl` row. `prompt` is the full prompt text. `tags` is ordered, and `tags[0]` is the primary grouping key. The optional `attachments` list holds `{kind: "image"|"file"|"url", ref, alt?}` items shown alongside the prompt, and the optional `meta` is any dict, shown in the transcript header.

```json
{ "prompt": "Assess the damage to this box.",
  "tags": ["crushed", "hard"],
  "attachments": [{"kind": "image", "ref": "baseline/inputs/case_3.png", "alt": "dented corner"}],
  "meta": {"carrier": "ground"} }
```

The full viewer renders attachments; the lite report does not, and the files are opened from their `ref` paths.